An integration that lets users log in or pay for usage with their Claude account may need rework later, because the endpoints it calls, the parameters it sends, and the behavior it relies on aren't fixed yet. Production use might not be a good fit for now. Two sets of terms govern access: the Service Specific Terms, and the agreement that the developer has with Anthropic, such as the Commercial Terms of Service. All of this follows from Claude Platform OAuth being prerelease software, which Anthropic calls a Beta Service.